**Q: With the Common Room plugin's call-prep skill, I have to say what kind of call it is or Claude can't prep it, right?**

No. When the user doesn't name the call type, the call-types guide in the Common Room plugin's call-prep skill instructs Claude to infer it from context. The guide maps context to call type like this:

- A trial plus early signals points to Discovery or Demo.
- An active CRM opportunity points to Demo, Evaluation or Negotiation.
- An existing customer with a renewal date points to Renewal or QBR (Quarterly Business Review).
- Expansion signals point to an Expansion conversation.
- Support tickets combined with declining usage point to a Save call.

The first three patterns narrow the choice to two or three types, while the last two identify a single one.